Claude Platform on AWS offers sixteen models in four families.

- Claude Fable: `claude-fable-5-2`, `claude-fable-5-1`, `claude-fable-5`
- Claude Opus: `claude-opus-5-6`, `claude-opus-5-5`, `claude-opus-5`, `claude-opus-4-8`, `claude-opus-4-7`, `claude-opus-4-6`, and the deprecated `claude-opus-4-5`
- Claude Sonnet: `claude-sonnet-5-6`, `claude-sonnet-5-5`, `claude-sonnet-5`, `claude-sonnet-4-6`
- Claude Haiku: `claude-haiku-5-5`, `claude-haiku-4-5`

Each string is the model ID that goes in the `model` parameter of a request sent through this Anthropic-operated AWS offering.